**Q: I was planning to use `openshell logs` as my lasting record of everything an NVIDIA OpenShell sandbox was denied, files included. That works, doesn't it?**

It does not. As described for the OpenShell demo for Claude Managed Agents in anthropics/claude-quickstarts, the network log is a buffer in the memory of the gateway, the local service that creates sandboxes. It holds 2,000 lines per sandbox. The log is lost when the gateway restarts or the sandbox is deleted, and stopping a sandbox drops the last half second.

Filesystem denials are not logged at all. For durable export, see OpenShell's logging docs at https://docs.nvidia.com/openshell/latest/observability/accessing-logs.